**Does Claude Code abandon an MCP task when its time to live runs out?**

No. An elapsed time to live isn't a reason for Claude Code to drop a task that a Model Context Protocol (MCP) server returned for a long-running tool call. The server should still send the value in its task answer, because the MCP tasks extension requires it alongside two timestamps, `createdAt` and `lastUpdatedAt`. A `null` value is permitted. The time-to-live field, expressed in milliseconds, is `ttlMs`.